A product manager at a training company is scoping a trivia game that participants play during Zoom calls. Before assigning work, he wants to know which areas the build touches, in what order, and whether any of them can be skipped.

The partner-built Zoom plugin for Claude, in anthropics/knowledge-work-plugins, gives a skill chain for in-meeting Zoom Apps, an ordered sequence of the plugin's skills:

```
zoom-apps-sdk  -->  oauth  -->  zoom-rest-api (optional)
```

The plugin's in-meeting apps guide names `zoom-apps-sdk` as the primary skill, so it comes first. Next is `oauth`, which covers authentication. The last skill, `zoom-rest-api`, covers server-side API calls and is marked optional, so it is the one step the manager may leave out of the plan.